An engineering manager at a logistics company is about to force a deployment-helper plugin on everyone. She thinks of it as something that only affects Claude chat, until a developer asks whether it will run scripts on his laptop.

It can. On Claude Team and Enterprise plans, organization plugins set to "Installed by default" or "Required" also install in Claude Code for users who sign in with their Claude account. In Claude Code, the plugin's hooks, sub-agents and MCP servers run on the user's own computer. A "Required" plugin can't be disabled there, so a developer has no way to switch off a hook that misbehaves. Her next step is to read through the plugin's hooks before she sets it to "Required" in Organization settings > Plugins & skills.